**`settings` and `sources` with mixed levels**

`settings` and `sources` in a Claude Tag API channel response (beta, Claude Enterprise only) can show a different level for each value. In this excerpt, read with `include_inherited` set to `true`, the workspace turned Claude off, the organization-wide Slack defaults supplied the instructions, and the channel chose the model.

```json
{
  "settings": {
    "enabled": false,
    "instructions": "Be brief.",
    "model": "claude-opus-5-6"
  },
  "sources": {
    "enabled": {
      "type": "slack_workspace",
      "slack_workspace_id": "slws_011CZkZnWa7xPc3uJfZe5LgT"
    },
    "instructions": [{ "type": "slack_default" }],
    "model": {
      "type": "slack_channel",
      "slack_channel_id": "slch_011CZkZmRt4vNq8sHbYw2KdX"
    }
  }
}
```